To an agent in Claude Managed Agents, persistent memory looks like a directory in its container. It uses the same file tools on that directory as on any other files, both for reading and for writing, and it knows the directory exists because a system-prompt note says so. The directory is a mounted memory store, the public beta feature for text documents that last across sessions. It appears when the developer lists the store in the session's `resources[]` array.